Before approving a new tool for his robotics team, an engineering lead named Kwame wants to know exactly what he is installing and whether each stage of their vision work has something dedicated to it.

The Ultralytics YOLO plugin for Claude lists its contents on its marketplace page, and there are eight skills:

```
platform-cli
yolo
yolo-datasets
yolo-export
yolo-inference
yolo-models
yolo-training
yolo-tuning
```

Six of them follow a single stage each: datasets, export, inference, models, training and tuning. The `platform-cli` skill deals with operating Ultralytics Platform from a terminal, script or app code, and `yolo` is the broad one, described as being for any task involving Ultralytics Platform, the Python package or the yolo CLI. Kwame can check his team's workflow against these eight names before adding the plugin.